No charge arises for a model's try at a Claude API request if that try never started, or if sticky routing (which bypasses the first model on later conversation turns) skipped it. A refusal issued before any output is conditional: the cost depends on whether the refusal falls in a billed category. These cases come from the rate rules of server-side fallback, the beta feature that hands a refused request to another model.